**Q: Am I right that Wyoming Medicaid has no separate PDF per service, so you have to link to a page inside a larger file?**

Yes. The state Medicaid scrape checklist (`STATES.md`) in the anthropics/healthcare fraud-detection skill says Wyoming's Acentra fiscal-agent portal publishes three monolithic PDFs, one per claim type: CMS-1500, Institutional and Dental. Policy for an individual service is therefore addressed with a `#page=` anchor that points to the chapter inside the relevant PDF. The filenames are versioned quarterly. Access is open, with curl returning 200 and no login needed. The index URL on record is https://www.wyomingmedicaid.com/portal/Provider-Manuals-and-Bulletins. The checklist adds that pharmacy is carved to a pharmacy benefit manager and that HCBS waivers are on health.wyo.gov.